Judging an AI's output is possible when you already know what a good result looks like, and people know that for work they regularly do by hand. That is why a newcomer to Claude Code should choose the repetitive job that takes up the most hands-on time and have Claude rebuild it, according to Adam Ward. Ward is a field marketer at Anthropic who replaced his own manual Sunday preparation of sales updates with a weekly digest, and he gave this advice in an article on August 24, 2026.